Traces from an older version of a greenhouse monitoring assistant all have the same shape: one stretch of reasoning at the top, then a row of sensor lookups, then a verdict. A surprising humidity reading in the third lookup gets no visible consideration at all. The developer wonders whether that shape is fixed.

The trace shows a turn without interleaved thinking, where Claude thinks once, at the start of its turn. With interleaved thinking, which is thinking between tool calls, a model such as Claude Opus 5.6 can think again after each tool result, including the humidity reading. On the Messages API this comes by default with adaptive thinking, for example `thinking={"type": "adaptive", "display": "summarized"}`, where the `display` value makes the thinking readable. If the assistant runs on Claude Opus 4.5 or Claude Haiku 4.5, it interleaves only with the deprecated extended thinking and the beta.